# Questions about changing results in Claude Security

Teams that compare one scan with the next in Claude Security (beta, Enterprise plans) often ask why the list of findings moves, or why it doesn't.

**The code didn't change. Why did the results?**
Variation is part of the design. Claude Security is stochastic: an agent reasons about the code in context and adjusts its analysis for each run. Traditional static analyzers match fixed patterns instead. The adaptive approach supplies the depth that logic-level vulnerabilities require, and one consequence is that two runs over the same code may disagree.

**Did the latest scan cover the whole project?**
Not necessarily. After the initial baseline scan, Claude reviews the changes and may run a full scan or an incremental one. The decision rests on risk, complexity, your scan effort, your settings and scope, and how long it has been. Open the Activity tab to see which type ran and the specific changes that it scoped.

**We fixed this issue already. Why is there an open finding for it?**
When a fixed issue comes back into the code and a later scan detects it, the normal result is a new open finding. The original remains marked fixed. It changes only if someone reopens it manually or through the project's chat.

**Will a finding that we dismissed return the same way?**
No. Dismissed findings stay closed. Claude recognizes a repeat report of the same issue, matches it to the dismissed finding, and keeps that finding closed. The available reasons are false positive, accepted risk, duplicate, or another reason, and you can add a triage note. Reopening a dismissed finding is up to you and is possible at any time.